Suppose an iOS/Android app is already built on React Native, and its users should be able to join or start Zoom meetings from within the app's navigation. If the team also prefers the Zoom Meeting SDK's own UI, reached through the React Native wrapper, over building a custom video stack, the Zoom plugin for Claude has a matching flow. Those three circumstances are what the plugin's guide, React Native Meeting Embed, lists under "When to Use".